**Interface Methods reference in zoom-meeting-sdk-windows**

Interface Methods (`references/interface-methods.md`) is the reference of required virtual methods in the zoom-meeting-sdk-windows skill of the partner-built Zoom plugin. The skill states that all virtual methods of a Zoom Meeting SDK for Windows interface must be implemented, and that this includes the WIN32-conditional methods. A developer who looks up "Abstract class error" in the skill's index is directed to this reference.